Priya maintains a SQL review plugin that her analytics team installs from a GitHub-hosted Claude Code marketplace, a `marketplace.json` catalog of plugins. She has finished a batch of improvements and wants to know which edit actually delivers them to her teammates.

The edit is to the plugin's `version`. Claude Code computes a version for each plugin and gives a user a new copy only when that computed version differs from the one they already have. It reads the version from `plugin.json` first, then from the plugin's marketplace entry. Priya keeps hers in `plugin.json`, so she changes `"version": "1.0.0"` to `"version": "1.1.0"` and pushes.

Teammates receive the release through background auto-update if it's on, or by running `claude plugin update <plugin>@<name>` in the shell. One exception applies: a plugin loaded in place from a marketplace added from a local path isn't controlled by `version`.